A paralegal has a finished-looking preservation letter on screen and a deadline approaching. She notices a paragraph at the bottom of the chat preview warning her not to circulate it, and she wonders whether employees will see it too.

They won't. The legal-hold skill in Anthropic's claude-for-legal litigation-legal plugin tells Claude to append this "send gate" note to the in-chat preview, and it is stripped before the notice goes to custodians:

> This is a draft legal hold notice for attorney review, not a notice ready to issue. Issuing a hold triggers preservation obligations the company will be judged on in any later spoliation argument, and the notice itself may be discoverable. A licensed attorney reviews, approves, and issues. Do not distribute this draft unreviewed.

The note is meant for her. Her next step is to take the draft to a licensed attorney.